Anthropic's client SDKs are general-purpose clients for the Claude Messages API. They exist for eight languages: Python, TypeScript, C#, Go, Java, PHP, Ruby, and Rust, with the Rust SDK in beta. Their reach goes beyond the Messages API. Claude Managed Agents, which runs agents in Anthropic's managed infrastructure, is covered too, along with most of the Admin API. Admin API coverage is not complete.